**Why would Anthropic need to know what country I'm in just for me to chat with Claude on the Free plan?**

Anthropic gives three purposes: making sure Claude is used in compliance with its terms, preventing abuse, and showing users the features available in their region. To do this in its consumer products, such as Claude Free, Pro and Max, it infers a coarse-grained location at the country/region level from your IP address and other signals. You cannot toggle this use off. It is distinct from the optional city/region-level location use for features like web search, which you can disable.